**Deciding what to do with each `stop_reason`**

Every Messages API response carries a `stop_reason`, which tells the caller why Claude stopped generating. A Model Context Protocol (MCP) client that forwards tool calls to a server needs to read it before using the reply. If it skips the check, a refusal or a truncated reply can look like an empty answer. The table shows the choices made by the Python example client in the MCP docs (2026-07-28 version), which runs `claude-haiku-5-5` with `MAX_TOKENS = 10000` and `MAX_TOOL_TURNS = 10`.

| `stop_reason` | Meaning | What the client does |
|---|---|---|
| `tool_use` | Claude wants to call tools. | It runs them and loops, up to `MAX_TOOL_TURNS` rounds. |
| `max_tokens` | The reply was cut off. | It shows the partial text, labels it incomplete, and leaves it out of the conversation. |
| `refusal` | Claude declined to answer. | It tells the user and deletes the query from the conversation. |
| anything else, usually `end_turn` | The reply is treated as complete. | It ends the loop. |

Only `tool_use` leads to another request, and that path has a ceiling. When Claude still asks for tools after the last permitted round, the client stops:

```python
if turn == MAX_TOOL_TURNS:
    final_text.append(f"[Stopped after {MAX_TOOL_TURNS} tool-use turns]")
    break
```

The two abnormal endings differ in what they discard. After `max_tokens` the partial assistant reply is never stored, and the user sees `[Reply cut off at the max_tokens limit]`. After `refusal` the query itself is removed so that a follow-up does not send it again, and the user sees `[The model declined to answer; the query is not kept in history]`.